**Q: I'm new to Claude Tag. We'd like Claude to look through our shared library repo for reference, but never change anything in it. Is that possible?**

Yes. Set that repository to **Read-only**. In a channel, the Claude GitHub App (Claude's own GitHub identity) can then clone the repository and read its issues and pull requests, but it can't push, open pull requests, or comment.

There are two limits. The level doesn't apply in one-to-one DMs from members who have connected a Claude account, because those DMs run on the member's own account. It also holds only where no other grant gives Claude write access, so a second grant at **Read and write** keeps the repository writable in the channels it applies to.